SB 24-205, the Colorado AI Act, appears among the US state laws in the AI Governance Currency Watch, a reference file of Anthropic's AI Governance plugin (anthropics/claude-for-legal). According to that file, as of May 2026 the act's effective date had been postponed to June 30, 2026 by SB 25B-004. It also records a pending ADMT Framework rewrite that would push the date to January 2027. The file directs readers to confirm the status with the Colorado Attorney General at coag.gov.